**Bash and file edits in Claude Managed Agents: whose machine, and do I set it up?**

They run in the session sandbox, and you don't provision it. With a custom Messages API loop, supplying a sandbox for agent-generated code is your job. In Claude Managed Agents (beta), the session sandbox takes care of bash, file operations and code execution, and built-in tools run inside it automatically without your client dispatching them. In Python, the built-in toolset goes on the agent definition:

```python
agent = client.beta.agents.create(
    name="Task Runner",
    model="claude-opus-5-6",
    tools=[{"type": "agent_toolset_20260401"}],
)
```

Custom tools work differently. Your client runs those itself when it receives `agent.custom_tool_use` events.